To get a beginner-level picture explanation of DNS, a user can type the slash command below, where the words after the command name are the topic:

```
/eli5 how does DNS work
```

The skill behind the command receives that topic by way of the last line of its SKILL.md:

```
Topic: $ARGUMENTS
```

That skill is eli5, which belongs to the eli5 plugin in anthropics/claude-plugins-community on GitHub and explains a topic as if to a 5-year-old.